**"Action already taken" and "Open questions" in an incident intent.md**

"Action already taken" and "Open questions" are the last two sections of the intent.md that the Claude monitoring agent writes in the AI-native SDLC playbook's example incident. The first states what the agent did before anyone triaged the finding, and the second lists what it could not settle. The rollback-deploy runbook it ran had been approved in advance.

```markdown
## Action already taken
Ran the rollback-deploy runbook at 14:02. It reported version 8c41d07 live again at 14:04.
## Open questions
Who asked for live status, and is 60 seconds too slow for them?
```